**Getting a draft that only needs editing**

A lawyer saves time when a first draft needs revision and not a fresh start. Readers of legal research memos look for a familiar sequence, with the question presented first, then a short answer, the discussion and the open issues. Listing those sections explicitly in the prompt to Claude Cowork, a practice known as dictating the structure, produces a memo already in that shape.